Ten minutes ago, a comment on Lena's pull request said that Claude would find the cause of a failed unit test and push a fix. No commit has shown up yet, and the slow integration checks are still spinning. She suspects that something is stuck and thinks about writing the fix herself.

A pause like this can be deliberate. PR Steward, the agent that works on GitHub pull requests you open in repositories where it's on, can wait before it pushes a fix, for example while other checks are still running. When it waits, it says so in a comment, so Lena should read the latest comments first. Once it pushes, a commit by `Claude <noreply@anthropic.com>` appears on her branch, followed by a progress comment that says what changed and how to undo it.